Asking Claude to change the membership of a team, adjust Teams permissions or alter Teams settings won't work through the Microsoft 365 connector. What Claude can do is start a new chat, send a chat message, and post or reply in a channel, provided an admin has enabled the tools, as every write tool for work or school accounts requires. The connector lists this among its current limitations: Teams write access covers messaging only.